Priya leads a small web team and has two worries about Claude Code shipping releases. For staging, she wants the developer at the keyboard to confirm each release. For production, the decision belongs to the release manager, who is never in that session.

Claude Code hooks cover both cases. A hook is a script that runs before Claude acts, and it can allow the action, ask, or block it. An ask pauses the action until the person running the session confirms it, which suits staging. It does not suit production, because the person answering would be the developer rather than the release manager. When the approver is someone else, the hook looks for that person's recorded approval, such as an approved change ticket, and blocks the action until the record exists.